**We're on a Claude Enterprise plan and files aren't moving to our connector. Is there an admin switch?**

Yes. On Team and Enterprise plans, an Owner opens **Organization settings > Connectors** and looks under **File transfers**. There are two toggles: **File uploads to connectors**, for files that Claude sends to a connector's tools, and **File downloads from connectors**, for files those tools return. The Owner can turn on either one or both.

Some organizations can't use file transfers at all. Examples are organizations with HIPAA settings, zero data retention, customer-managed encryption keys, an IP allowlist, or a default workspace that keeps data outside the US. Check whether yours has one of those settings before debugging the MCP server.